A bug-tracker integration that Amara maintains rejects calls with an error whenever a required field is missing. She would rather have her MCP server pause, ask for the field and carry on, while holding no state itself.

The ephemeral workflow of Model Context Protocol proposal SEP-2322 (created 2026-02-03), meant for tools that accumulate no server-side state, allows this. A server MAY respond to any client-initiated request with an `InputRequiredResult`, an incomplete response marked `"resultType": "input_required"`. Two fields are optional in it. The result MAY include `inputRequests`, which lists what the server needs from the client, such as an `elicitation/create` request. It MAY also include `requestState`, an opaque string that carries the server's progress through the client.

Amara's first reply can hold only `inputRequests`, because the tool arguments are re-sent on retry. A later reply can hold both fields once there are answers to keep.